A training coordinator named Marcus has a workshop series to get off the ground. He has to set up the events, change details as plans shift, sign up the staff who will attend, sort them into groups and then watch how involved they are.

His organization runs its webinars on Livestorm, and the Livestorm plugin in the Claude marketplace covers each of these steps. Its listing says users can create and update events, register and segment participants, and monitor engagement from Claude. Segmenting means dividing participants into groups. Marcus can phrase requests the way the listing's examples do, such as "Create a product demo event for next Wednesday with a morning and afternoon session," adapting the event type and dates to his own workshops.